`ANTHROPIC_SERVICE_ACCOUNT_ID` holds the ID of the Anthropic service account that a federated workload acts as. It is one of five variables set on a workload that uses Idira Secure Workload Access (SWA) and Workload Identity Federation to call the Claude API, in the setup where spiffe-helper keeps a JWT-SVID (SWA's short-lived identity token) in a file.

| Variable | Value |
| --- | --- |
| `ANTHROPIC_SERVICE_ACCOUNT_ID` | ID of the Anthropic service account |
| `ANTHROPIC_FEDERATION_RULE_ID` | ID of the federation rule |
| `ANTHROPIC_ORGANIZATION_ID` | ID of the organization |
| `ANTHROPIC_WORKSPACE_ID` | ID of the workspace |
| `ANTHROPIC_IDENTITY_TOKEN_FILE` | `/run/swa-agent/anthropic/token` |